Someone who wants one Claude Code subagent to use extended thinking differently from the main conversation will find no setting for it. The definition of a subagent (a helper that works in its own context window) can choose a model with the `model` field and an effort level with the `effort` field, but thinking has no equivalent. Whatever the main conversation is configured to do carries over to its subagents, because extended thinking is inherited.